**Q: A teammate's old notes list "466–499 system prompt tokens" for Claude computer use. Still valid for the new toolset?**

Those notes describe the earlier tool versions, `computer_20251124` and `computer_20250124`. For them, computer use adds 466–499 tokens to the system prompt, and each tool definition costs about 735 input tokens (a figure measured with `computer_20250124`).

Neither number applies to `computer_toolset_20260801`. Declaring that toolset with its default members adds about 4,500 input tokens to a request, an amount that covers both the member tool definitions and the tool use system prompt. Check which version string your requests declare, then use the matching set of figures.